**Q: First time writing a Claude Code hook script. How does it find out which session it's in or what triggered it?**

It reads JSON from stdin (standard input). According to the hook-development skill in Anthropic's plugin-dev toolkit, all hooks receive five common fields this way:

```json
{
  "session_id": "abc123",
  "transcript_path": "/path/to/transcript.txt",
  "cwd": "/current/working/dir",
  "permission_mode": "ask|allow",
  "hook_event_name": "PreToolUse"
}
```

The `session_id` field identifies the session, and `hook_event_name` names the event that fired, such as `PreToolUse`. You also get `transcript_path` for the transcript file, `cwd` for the current working directory, and `permission_mode`, whose value is "ask" or "allow". In bash, the skill's examples capture the JSON with `input=$(cat)`. Some events add fields of their own to this common set.